Priya runs a three-person staffing agency and already does much of her writing in Claude. Her candidate records live in Manatal, and she is tired of switching windows and pasting details back and forth. She wonders whether the two can be connected.

They can, through the Manatal plugin in the Claude marketplace, found at claude.com/marketplace/plugins/manatal. Its listing carries the tagline "Your AI recruiting assistant, inside Manatal" and opens with the line "Bring Manatal into Claude." The point of the plugin is that recruiting data held in Manatal becomes reachable from within Claude. To set it up, Priya goes to that listing page and uses the "Add to Claude" button, which opens in a new tab.